Two jobs come up when connecting a JS/Node project to Patchstack through Claude: getting Patchstack set up in the project, and later finding out how far that setup has come. Each job has its own skill. The first is called "setup" and the second "next", and these two skills are what the Claude marketplace listing shows as included in the Patchstack plugin.